**I loop over `CreateBreakoutRoom()` to make ten rooms with the Zoom Windows Meeting SDK. I assume the batch helper is just tidier syntax and no faster. Right?**

No. The Zoom plugin's Windows Meeting SDK guide, in Anthropic's knowledge-work-plugins repository, says that the Level 4 helpers, the deepest objects in the SDK's hierarchy, exist specifically for performance, and it advises batching when possible. It labels ten individual calls on the `IBOCreator` as slow and a single `IBatchCreateBOHelper` transaction as fast, since the ten rooms go out as one batch call.

```cpp
// SLOW - 10 individual calls
for (int i = 0; i < 10; i++) {
    creator->CreateBreakoutRoom(roomNames[i]);
}

// FAST - 1 batch call
IBatchCreateBOHelper* batch = creator->GetBatchCreateBOHelper();
batch->CreateBOTransactionBegin();
for (int i = 0; i < 10; i++) {
    batch->AddNewBoToList(roomNames[i]);
}
batch->CreateBoTransactionCommit();
```